**Q: I always install `latest` so I get security fixes. Isn't that the safest setup for local MCP servers?**

For a local Model Context Protocol server, install one specific version instead. With `latest`, a compromised future release can land on your machine through an auto-update without any decision from you. Pinning, meaning fixing the version you run, closes that path.

Your concern about fixes is valid, however, and pinning has a cost. When a security advisory is published for the version you pinned, the pin is the very thing that leaves you vulnerable. So the two practices go together: pin the version, and keep a deliberate habit of updating, so that you move to a fixed release on purpose when an advisory affects what you run.